What makes the Anthropic CLI (`ant`, 1.42.0 or later) decide that a command is meant for Claude Platform on AWS? Consider a shell whose only AWS-related setting is a region exported as `AWS_REGION`. The CLI doesn't choose AWS in that shell. It does choose AWS, provided no higher-ranking credential is set, once it is given an API key from the AWS Console, the AWS workspace ID, or the region as the flag `--aws-region`.